**Q: Quick check: for a denial in Anthropic's Prior Authorization Review skill, writing "not medically necessary" as the reason is enough, yes?**

It is not enough. The Decision & Notification subskill of the Prior Authorization Review skill, in Anthropic's anthropics/healthcare repository, uses that exact phrase as its example of a vague denial reason that Claude should not write. The instruction for denial reasons is to be specific: "Cite exact criteria not met with policy references." A denial reason therefore names the criteria that the request failed and points to the policy behind them. The subskill's quality checklist also requires that denial reasons be documented before the stage completes on a denied request.